An archivist, Ingrid, has received a long PDF of meeting minutes. Her first questions are simple: how many pages does it have, and can she get all of its words into one string to search?

The quick start of the `pdf` skill in the research-agent demo (GitHub repository anthropics/claude-agent-sdk-demos) answers both with the Python library pypdf. `PdfReader` opens the file, `reader.pages` holds its pages so `len(reader.pages)` gives the count, and each page's `extract_text()` output is appended to a growing string.

```python
from pypdf import PdfReader, PdfWriter

reader = PdfReader("document.pdf")
print(f"Pages: {len(reader.pages)}")

text = ""
for page in reader.pages:
    text += page.extract_text()
```

The import also brings in `PdfWriter`, the class the same skill uses for writing files, although reading the minutes needs only the reader.